**Managed-configuration keys in Claude Desktop on 3P: where they can be set**

A managed-configuration key is a named setting for Claude Desktop on 3P, the third-party deployment of the Claude desktop app. By default, a key can arrive by three routes: an MDM (mobile device management) profile, the local configuration file, or the response of a bootstrap server. A label in an individual key's entry can override this default, so the three routes are not guaranteed for every key. Some keys also carry an Admin Console badge, which means they work with that additional kind of deployment.